Dynamic filtering is a capability of the web search and web fetch tools on the Claude API, added on February 17, 2026. It uses code execution to filter results before they reach the context window. The benefits are better performance and reduced token cost, since the filtering step happens ahead of the point where results enter the model's context.